**If a client's portfolio lagged its benchmark, that comes up first in the talking points, correct?**

Correct. In the Claude for Financial Advisors pre-meeting template, the section Talking Points & Anticipated Questions opens with an Underperformance point, which holds an honest explanation. It comes ahead of everything else in that section, including any research platform block. The point is conditional: it appears only when the portfolio trailed its benchmark. For a portfolio that did not trail, the template says to omit it, so the prep document has no Underperformance entry at all.